Zoho CRM is a cloud-based sales and customer platform that brings sales, marketing, and customer service together. Teams use it to manage leads, contacts, accounts, and deals. Several named features cover particular jobs: Blueprint lets teams follow structured sales processes, workflows and Cadences automate follow-ups, and Zia supplies AI insights. Zoho CRM has a connector listed in the Claude marketplace that links the platform to Claude.